# Glossary: saving session files before a rollback

These terms apply to self-hosted Claude Managed Agents when an operator returns to an old release or to a database backup.

**Sessions at risk in a restore.** The sessions created since the backup. Creation time therefore decides whose `/workspace` files to save. Kubernetes reports it in `.metadata.creationTimestamp` of each `sandboxclaims` object, or of each `sandboxes` object on Google Kubernetes Engine (GKE). Docker Compose reports it through `docker volume inspect <name>`.

**Sessions at risk in a redeploy of 0.16.x or earlier.** All sessions that ran after the upgrade, whenever they were created. A session that predates the upgrade counts if it ran afterward.

**Workspace volume.** On Docker Compose, the volume that holds one session's `/workspace`. Its name has the form `<project>-ws-<session-id>`, and a label finds it:

```bash
docker volume ls --filter label=cma-server.workspace=true
```

**Workspace archive.** A `.tar` file with the files to keep, one per session. On Docker Compose, take both values from the volume's name. The command confirms that the volume exists and then reads it through a read-only mount:

```bash
project=<project>
session=<session-id>
docker volume inspect "$project-ws-$session" >/dev/null &&
docker run --rm --pull never --user 0 --entrypoint tar \
  --mount "type=volume,source=$project-ws-$session,target=/workspace,readonly" \
  "$project-sandbox" -C /workspace -cf - . > "workspace-$session.tar"
```

**Untrusted files.** Everything in a workspace archive, because an agent wrote it. Confirm with `tar -tf` that the expected files are listed, and unpack into an empty directory. Don't run `git` in that directory, and remember that an editor or a shell prompt can run it for you.